The "Build & meta" group in Anthropic's Small Business plugin holds four skills, and none requires a connector. `build-agent` can optionally use whatever it builds against. `build-connector` can optionally use Emergent and Zapier. `smb-onboard` falls back to an interview-based approach that recommends what to connect. `brand-style` can optionally read the business's website via WebFetch, and its fallback is a plain-words brand description, or the house default if the owner skips that step.